**What does the response look like when Claude pauses without waiting?**

*I'm writing a parser for async tool conversations on the Claude Messages API. I expected some pending marker or special stop reason while my job runs.*

You get the ordinary one. When Claude ends its turn while a call is still running (answered so far only with `status: "running"`), `stop_reason` is `end_turn` and the response contains no tool call. That includes `wait`, the tool Claude otherwise calls when it has nothing else to do or say, so you have nothing to answer yet.

The API doesn't report which calls are running, so your application tracks that itself. Once a running call has a result, send it in a new `user` message as a `tool_result` with the original call's `tool_use_id`.